**Taking a user out of an organization, and other user operations in TypeScript**

Taking a user out of an organization uses the HTTP verb DELETE, but the Anthropic TypeScript SDK does not call the method `delete`. It is `client.organization.users.remove`, which gives back a `UserRemoveResponse`. Seeing the organization's users produces an `OrganizationUsersPage` through `list`. Reading one user goes through `retrieve` and changing one goes through `update`, with an `OrganizationUser` as the result of both. Creating a user is not an operation this namespace offers.

```
// DELETE /v1/organizations/users/{user_id}
client.organization.users.remove(userID)

// GET /v1/organizations/users
client.organization.users.list({ ...params })

// GET /v1/organizations/users/{user_id}
client.organization.users.retrieve(userID)

// POST /v1/organizations/users/{user_id}
client.organization.users.update(userID, { ...params })
```